Get Compliance Settings (`GET /v1/organizations/compliance_settings` in the Claude API) takes parent organizations into account. Its `state` field reflects whether the Compliance API is enabled. For an organization that has a parent organization, the value read is the state inherited from the parent's configuration, or `enabled` if the Compliance API is on for that organization by itself.